**Q: Slack's audit log shows the Claude app joining a channel with no inviter listed. Nobody remembers inviting it. Is it wandering into channels by itself?**

No. That entry is what Slack records when the Claude app adds itself using its `channels:join` scope, which happens after one of these triggers:

* A member selected **Add to channel** or **Approve and post**.
* A member picked a channel in a suggestion message.
* The channel's name matched an auto-join pattern.

Slack logs the join as the Claude app, names no inviter, and shows neither the member's selection nor the pattern that matched. An unexplained join therefore traces back to a button press or a pattern. Outside these paths, Claude does not join channels on its own.